**Method 2: when to skip the tool**

Method 2 in the Claude Messages API places `search_result` blocks (citable text with a source and title) directly in the user message, with no tool call involved. Three cases favor it:

- **Pre-fetched content:** the search results already exist before the request.
- **Batch processing:** multiple search results are processed at once.
- **Testing:** citation behavior is checked against known content.

Dynamic, real-time retrieval belongs to Method 1, where a custom tool returns the blocks. Managed Agents does not offer Method 2, because it accepts search results only in tool results and not in `user.message` events.